**How do I spot the compaction message in my tool runner loop? One message also shows zero tokens. Was it free?**

With the `compact-2026-09-04` beta, the Anthropic TypeScript SDK's tool runner yields the compaction response like any other message after you schedule one with `runner.compactBeforeNextTurn()`. It has `stop_reason: 'compaction'`, and the summary is in the `content` of its first content block.

The zeros don't mean it was free. The top-level `usage.input_tokens` and `usage.output_tokens` are 0 on this message, and what the compaction cost is reported in `usage.iterations`.

```ts
for await (const message of runner) {
  if (message.stop_reason === 'compaction') {
    console.log(message.content[0], message.usage.iterations);
  }
}
```

The compaction response does not count towards `max_iterations`.